Warp launched in 2021, at a point when, according to Anthropic's case study, the terminal hadn't seen meaningful investment in three or four decades. The team began by trying to improve the terminal's fundamental UI. As language models became readily available, it added natural-language-to-shell-command translation, a chat assistant panel, and then "agent mode," one of the first command-line agents with direct terminal access for running commands and reading files.